A fleet-maintenance app saves only the ID of its repair-scheduling assistant in its database. The developer now wants to lock new jobs to the setup that just passed testing, but has no record of which revision that is and has been counting deploys to guess.

Claude Managed Agents reports the number directly. Both `agents.create()` and `agents.update()` return `version` in the response, and it should be stored alongside the `agent_id`. For an agent that already exists, `GET /v1/agents/{id}` returns the current latest version in `.version`.

That integer pins a session, a stateful interaction with the agent. In the Python SDK's beta namespace, with `agent` holding such a response:

```python
session = client.beta.sessions.create(
    agent={"type": "agent", "id": agent.id, "version": agent.version},
    environment_id=environment_id,
)
```